`sk-ant-api01-` is the prefix of a Compliance Access Key secret, the value that authenticates a Claude Enterprise integration to the Compliance API. The full secret is displayed only once, at the moment the key is created, so copy it then and store it in your secrets manager. Two places it must never go are source control and SIEM forwarder configuration. Handle it as you would a production database credential.